To keep pages fast for readers in many countries, a comics publisher runs its site logic close to visitors instead of on one central server. Part of it lives on Cloudflare, part on Vercel, and one older service uses Nitro. The publisher wants Claude to write short blurbs for new issues and wonders where that code can live.

The Anthropic TypeScript SDK (`@anthropic-ai/sdk`), which gives TypeScript and JavaScript code access to the Claude API, lists both Cloudflare Workers and Vercel Edge Runtime among its supported runtimes. Nitro is supported too, as long as it is v2.6 or greater, so the team should check the version of that older service first.

If the publisher later adopts a runtime that is not on the supported list, the way to register interest is to open an issue, or upvote an existing one, at github.com/anthropics/anthropic-sdk-typescript.